**What the agent create and update responses show for `model`**

The response to creating an agent (`POST /v1/agents`) or updating one (`POST /v1/agents/{id}`) in Claude Managed Agents returns a normalized `model`. It echoes `effort` in object form, and any `model` fields the request left out come back filled with their defaults. Sending this value:

```json
{"id": "claude-opus-5-6", "effort": "high"}
```

produces a response in which `effort` reads `{"type": "high"}`.